**`error.details.error_code` in Create Plugin responses**

`error.details.error_code` is the place in the response body where Create Plugin (`POST /v1/organizations/plugins`) reports its endpoint-specific error codes, such as `plugin_name_taken` or `registration_pending`. These codes are not the only possible failures, because the endpoint can also return the Claude API's general HTTP errors. Create Plugin is part of the Plugins API, which is offered to Claude Enterprise organizations only.